**RBAC Groups with owner access and the Claude organization API**

When an RBAC Group has a role attached that grants owner access, the Claude organization API refuses three kinds of change: adding members to it, whether directly or through an invite, removing its members, and deleting it. Those changes belong in the organization's admin settings in Claude instead. The refusal arrives as HTTP status 400 with a details object of type `RBACGroupGrantsOwnerAccessErrorDetails` and this error code:

```
error_code: "rbac_group_grants_owner_access"
```